A nonprofit lacking a large procurement or security team found its vendor review shorter because one provider covered both of its uses of Claude. A single Data Processing Agreement and a single set of commercial terms applied to daily work in the Claude Enterprise interface and to production jobs like automated grading on the Claude API. Anthropic's published documentation was enough to complete the vendor security forms and a formal privacy impact assessment. The nonprofit was Prosper Global, and the assessment of the time saved came from its AI Solutions and Delivery Manager, Nayid Orozco.